**Required and optional fields of `ZoomVideoSDKSessionContext`**

`ZoomVideoSDKSessionContext` is the struct that `IZoomVideoSDK::joinSession` takes in the Zoom Video SDK for Linux. Three of its string fields are required: `sessionName`, `userName` and `token`, the last of which holds a JWT token. A fourth string, `sessionPassword`, is optional. All four are declared as `const zchar_t*`, and the struct has further fields that the excerpt below omits.

```cpp
struct ZoomVideoSDKSessionContext {
    const zchar_t* sessionName;          // Required
    const zchar_t* sessionPassword;      // Optional
    const zchar_t* userName;             // Required
    const zchar_t* token;                // Required: JWT token
    // ...
};
```